A museum's loan form mixes layouts, and the registrar wonders where typed answers belong in each. For PDFs without fillable fields, FORMS.md in the research-agent demo's pdf skill (anthropics/claude-agent-sdk-demos) gives a rule for each common layout. With a label inside a box, the input area lies to the right of the label and extends to the edge of the box. With a label before a line, the area is above the line and covers its entire width:

```
Email: _______________________
```

The same rule applies to a label under a line, a layout common for signature and date fields:

```
_________________________
Name
```

With a label above a line, such as "Please enter any special requests:", the area extends from the bottom of the label to the line and includes the line's entire width.